A retail group runs Claude in several subsidiaries, each with its own organization linked under one Claude Enterprise parent organization. The developer of the group's headcount report plans a secrets table with one credential per subsidiary and a loop that swaps keys between requests.

That table is unnecessary. In the Compliance API, a Compliance Access Key (`sk-ant-api01-...`) that covers the parent organization returns data from every linked organization underneath it, so a single key reaches the entire tree.

The report can call `GET /v1/compliance/organizations`, which returns every organization the key covers, and then request `GET /v1/compliance/organizations/{org_uuid}/users` for each `uuid` it received, sending the same key in `x-api-key` each time. The key needs `read:compliance_org_data` for the first call and `read:compliance_user_data` for the second.